**What exactly does Claude Managed Agents remember about a session, and where does it keep it?**

Three things are stored server-side: the conversation history, the state of the sandbox, and the outputs. A session is a running agent instance inside an environment, working on a specific task, and Claude Managed Agents (in beta) is stateful by design. Sessions are long-running and resume cleanly after pauses.

Transcripts persist until you delete them, and you can delete a session through the API at any time. This stored state is also why Managed Agents is not currently eligible for HIPAA Business Associate Agreement coverage or for Zero Data Retention (ZDR). The ZDR exception is self-hosted Managed Agents under Legacy ZDR, where you store that data yourself.